**Q: Our team runs the Claude Code VS Code extension through a third-party provider. I've always assumed `/bug` reports reach Anthropic the same way they do for everyone else. Correct?**

No. When the extension runs on a third-party provider, submitting a problem report sends nothing to Anthropic. The same is true if you have no Anthropic credentials. Claude Code sends the report only when you're signed in to Anthropic on a first-party connection. You get a warning in advance, because the report dialog states that nothing will be sent before you write. In your setup, submitting saves the report on your computer as a local archive, which requires Claude Code v2.1.284 or later. Passing that archive on to Anthropic is up to you.